Three questions come up for anyone new to skills in Claude Code: what a skill is, where skills are kept, and how Claude Code pairs a skill with an incoming request. By the end of one Claude Academy course, a learner is able to explain all three. That course is "Introduction to agent skills".